**I'm adding a lint rule that fails the build when a tool's `allowed_callers` string differs from the code execution version in the request. Good idea?**

That rule would flag valid configurations. For programmatic tool calling on the Claude API, where Claude's code calls your tools from a code execution container, `allowed_callers` accepts both `"code_execution_20260120"` and `"code_execution_20260521"`, and the two are interchangeable. A request that uses either tool version satisfies a tool that lists either caller. All four pairings work, including a request on `code_execution_20260521` with a tool defined as:

```json
"allowed_callers": ["code_execution_20260120"]
```

A more useful check confirms that the request includes the code execution tool at `code_execution_20260120` or later, since programmatic tool calling requires that.